**Children of `anthropic.compaction`**

The `anthropic.compaction` span, which the Claude API emits in OpenTelemetry traces when it compacts context for a Messages API request or a Managed Agents session, has `anthropic.model_request` spans as its children. There is one such child for every model request that the compaction makes. Those children are also where the compaction's model and its token usage are recorded, so read both values from the `anthropic.model_request` spans.